**Q: I'd like Claude to install npm packages and clone repos during a Cowork task, but I don't want to open up the whole internet. Is there a middle option?**

A: There is. On individual plans, set **Which sites to allow** to **Standard download sites only** (under **Settings > Capabilities**; the Free plan lacks this control). On Team and Enterprise plans, the admin sets **Domain allowlist** to **Package managers only**.

Shell commands in a Cowork task on your computer can then reach:

- `anthropic.com` and `claude.com` hosts
- domains under **Add a website** or **Additional allowed domains**
- common package registries
- `github.com`

With this option, `github.com`, `registry.npmjs.org`, `registry.yarnpkg.com` and `crates.io` are download-only, so installs and HTTPS clones work while publishing and `git push` are blocked.